The "Admin Console" badge on a configuration key of Claude Desktop on third-party (3P) deployments means the key takes effect where the organization manages Claude Desktop from the Enterprise Admin Console. If the badge has no hover text, the console's hosted configuration can hold the key. Set it on the console's pages or, where no page has a field for it, by importing a configuration file or through the Admin API. A key with no badge and marked "Not available" can't be held by the hosted configuration, so the console can't set it.